# How to change Claude's instructions in the middle of a conversation

This procedure is for Claude API applications on models with preserved thinking, such as Claude Opus 5.6, Claude Sonnet 5.6 or Claude Haiku 5.5. On these models, editing content that was already sent can invalidate the thinking Claude produced after it. The model must also accept system messages, which are entries in `messages` with `role: "system"`.

1. **Leave the top-level system prompt alone.** Send an identical `system` value on every request.

2. **Write the new instruction as a system message.** Claude reads it as coming from you, the operator. A coding agent leaving its planning phase might append this JSON message:

```json
{
  "role": "system",
  "content": "Plan mode is off. You can edit files."
}
```

3. **Position it after the newest user message.** A user message that contains tool results counts. If the conversation currently ends with Claude's turn, hold the instruction until the next user message has been added, then append it. The API answers a request that violates the placement rules with a 400 error.

4. **Send it only on a change.** While the mode stays the same, there is no new system message to add.

5. **Keep it for the rest of the conversation.** Removing the message or changing its wording invalidates the thinking that follows it.

6. **Enforce limits in your own code.** A system message carries no guarantee that Claude complies. If the agent is in read-only mode, the code that executes tools has to apply that limit, for example by refusing to run a file edit.